A tool's input schema can come straight from a Go struct, so no JSON schema has to be written by hand. In the Anthropic Go SDK, you annotate the fields with `jsonschema` tags. Below, `City` is tagged as required and `Units` lists the enum values `celsius` and `fahrenheit`, and each field has a description.

```go
type GetWeatherInput struct {
	City  string `json:"city" jsonschema:"required,description=The city name"`
	Units string `json:"units,omitempty" jsonschema:"enum=celsius,enum=fahrenheit,description=Temperature units"`
}

weatherTool, err := toolrunner.NewBetaToolFromJSONSchema(
	"get_weather",
	"Get current weather for a city",
	handler,
)
```

Here `handler` is the function that runs the tool and accepts a `GetWeatherInput`. The constructor that builds the schema from those tags, yielding a tool plus an error, is `NewBetaToolFromJSONSchema`, the easiest and recommended option in the `toolrunner` package.